Midway through a conversation, a grocery-shopping agent unlocks a coupon tool and includes the updated `tools` list in its next request. The call fails with a 400, and the alert reads "thread error: undefined." The agent uses message threads, the Claude Messages API beta (header `message-threads-2026-08-12` on every request), where a continue request carries only new messages. Sending `system` or `tools` on a continue request, even as `null`, is a 400, and that 400 has no `error_code`. A continue request without `previous_message_id` fails the same way. The handler therefore has to treat `error.details.error_code` as optional and keep a branch for 400s that lack it. A valid continue request omits `system` and `tools` and includes:

```json
"thread": {"type": "continue", "previous_message_id": "<previous response id>"}
```

`system` and `tools` belong on create requests.